Hard-coded numbers in a config file tell a subtitle-generation service how fast it may send work to Claude. A former colleague typed them in long ago. The current maintainer doesn't know whether they describe the whole organization or only the workspace that the service runs in.

The Claude Platform Rate Limits API answers that question from code. A rate limit is a cap on how much traffic is accepted over a period of time. The API provides rate limit report endpoints at two levels, the organization and its workspaces, and the endpoints accept filters for narrowing a report. The maintainer can pull the organization report and the workspace report, then compare both with the values in the config file.

The report endpoints and their filters are documented at `https://platform.claude.com/docs/en/manage-claude/rate-limits-api.md`.